Pasting the JWT straight into an environment variable doesn't match how the Python examples for Sign in with Claude, a Claude Platform beta, load it. The client assertion (the short-lived token your identity provider issues to authenticate the app) sits in a file that rotates, so `client_assertion()` evaluates `Path(os.environ["CLIENT_ASSERTION_FILE"]).read_text().strip()` whenever it is called and gets the current contents. The environment only says where that file is, through the variable `CLIENT_ASSERTION_FILE`.